A `bundle_credential` object in a Claude Tag API response (beta, Claude Enterprise organizations only) carries fields beyond those of the request. `type` is always `bundle_credential`. `id` is the credential's ID and starts with `apc_`, and `bundle_id` is the Bundle's ID. `read_only` is a Boolean that is `true` for a read-only credential. `created_at`, `updated_at` and `last_used_at` are RFC 3339 timestamps for when the credential was added, last changed and last used.